"I stopped reading the bot's comments," admits Dana, who maintains a billing library. Her old review script looked only at changed lines, repeated the same nitpick twenty times and missed an edit that broke a caller in another file.

Code Review, Anthropic's hosted pull request reviewer on Team and Enterprise plans, works differently on both counts. A set of review agents analyzes the diff against the full codebase, not just the changed lines in isolation. The service then deduplicates and ranks the findings, so Dana reads a handful of real issues instead of a wall of nitpicks.

Each finding appears as an inline comment from Claude on the specific line, tagged by severity, with an explanation and a suggested fix. For an overview, Dana opens the pull request's check run, which holds a summary table of the findings.